`generateJWT()` is the helper in the Zoom plugin's Fast Mode Node Example that builds the JSON Web Token sent to Zoom Scribe. It sets `iat` to the current Unix time in seconds minus 30, then sets `exp` to `iat` plus `60 * 60` seconds, which is one hour. The `/transcribe` route calls it at the start of its handler, so every incoming request gets a newly generated token.

```js
const iat = Math.round(Date.now() / 1000) - 30;
const exp = iat + 60 * 60;
```